A `user.message` is how you get the workflow, the program for running many agents, that an agent in Claude Managed Agents (beta) wrote for your request. Send it only after the run has ended and the session is `idle`. The message should ask for the workflow word for word and tell the agent not to start another run:

```text
Print the workflow that you started the run with, word for word, in one code block. Do not start another run.
```